Claude Platform's Models API serves code that needs facts about a model. For Claude Sonnet 5, whose Claude API model ID is `claude-sonnet-5`, it offers a programmatic way to query two kinds of information: the model's limits and its capabilities. A program can use it to obtain those details directly, without a person looking them up and typing them in.